Ten minutes pass between granting access to a Google Cloud Storage bucket and that access working, according to the Anthropic Terraform provider's External Storage documentation. The timing matters because Anthropic checks the bucket at activation, and creating the storage activates it too. The bucket and Anthropic's access to it therefore come first, and the create of `anthropic_beta_external_storage` comes afterward.